**Q: My call to register a bucket with Anthropic failed. Where in the response do I find out what went wrong?**

For Create External Storage in the Claude API (`POST /v1/organizations/external_storage`, a beta endpoint that needs the `anthropic-beta: efs-2026-10-01` header), read the response body and look at `error.details.error_code`. That field carries the endpoint's own codes, such as `unsupported_region` or `storage_already_registered`. The HTTP status alone is too coarse to branch on, because six different codes share status 400. Your handler also needs a fallback path: like any Claude API method, this one can return the general HTTP errors in addition to its own codes.